# Image search with Brave in Claude Desktop on 3P

The built-in `websearch` server in Claude Desktop on third-party (3P) can use Brave, Tavily, Exa, or a custom server as its backend. When its `provider` is `brave` and the app is at version 20.10192.0 or later, Claude can also look for images on the web and show them in its answers in the Claude tab.

The feature starts off. An administrator enables it by setting `mcpAppWidgetsEnabled`, labeled **Interactive content**, to `true`. That key has a second effect: it also turns on ready-made cards, and records of Claude's responses leave those cards out.

An image search involves two Brave hosts. The app first sends the search terms to `api.search.brave.com` along with the Brave key. It then loads small copies of the images from `imgs.search.brave.com`, and those requests go without the key. A perimeter firewall or proxy needs to permit both hosts. The inference provider receives the search terms and the image titles, since both are part of the conversation. The images themselves are not part of it.

Image searches normally run with no approval prompt. A prompt appears in two cases: the user has set the search server to **Needs approval**, or `mcpPersistentAlwaysAllowEnabled` is `false`.

Some conditions remove image search altogether instead of adding a prompt. It is unavailable when the administrator turns off web search, when the administrator requires approval for web search, and when the user has blocked the search server. It is also unavailable in Code sessions.